Elena leads a team building a property-management assistant on the Claude API. In a planning meeting, three ideas come up: shorten Claude's old replies in the saved history, swap the instructions once a tenant mentions repairs, and add a scheduling function halfway through a chat.

Each idea touches something that an app should keep the same during a conversation:

- Every message in the conversation's list, including Claude's replies
- The system prompt, meaning the instructions that the app gives Claude
- Any tools, which are functions that Claude can use

Changing one of these means Claude's saved thinking no longer matches the conversation. On some models, including Claude Opus 5.6, the API can then return a 400 error instead of a reply. Elena's team settles the system prompt and tools before a chat begins and leaves saved messages untouched.